Dr. Okonkwo, a historian, has piled years of long research chats and projects into his personal Claude account. His institute joined a Claude Team plan, and when he tries to carry everything over, the screen tells him that his account holds too much data to move.

This is a known limit of Claude's voluntary migration for Team and Enterprise plans. For a personal account with too much data, "Bring what you can," the option that moves eligible content into the organization's workspace, isn't offered. Two routes remain. He can keep both accounts and switch between them by clicking his initials or name in the lower left corner. Or he can choose "Start fresh," which is still offered but moves nothing, closes the personal account and can't be undone. Because he needs the research, Dr. Okonkwo keeps both accounts.